One developer can work with several models in Claude Code on the same day, and a usage record can show them side by side. An example record for a single user lists `claude-opus-5-5` with its own tokens and estimated cost, then `claude-sonnet-5-5` with separate figures. Code that reads these records from the Claude API's beta endpoint `GET /v1/organizations/usage_report/claude_code` (Get Claude Code Usage Report) should loop over all per-model entries, which are stored in the `model_breakdown` array.